# Troubleshooting: Claude Desktop launches while the bootstrap server is unreachable

**Applies to:** Claude Desktop devices that get their configuration from a bootstrap server, the HTTPS endpoint named by `bootstrapUrl`.

**Symptom: the user is stuck in the degraded sign-in state.** This is expected when the server can't be reached at launch. The state lasts until the server recovers, unless the device can use an inference connection from its own configuration. On Claude Desktop 3.6556.1 or later, the tasks, Code sessions, projects, and scheduled tasks already on the device stay listed in the meantime.

**Symptom: scheduled tasks didn't run (3.6556.1 or later).** Check the device's own configuration for one of two causes.

- It has no complete connection to the inference provider. Tasks are held until the app gets its configuration from the server, and then each task that missed a run runs once.
- It sets both `bootstrapUrl` and a connection, and the server last named a different connection. Claude Desktop 20.24353.0 or later waits at launch for a valid connection from the server. Scheduled tasks don't run during that wait, and users can't start sessions either.

**Symptom: scheduled tasks ran without connectors or restrictions (3.6556.1 or later).** In any other case where the device sets a complete connection, due tasks run with that connection. They lack the connectors, restrictions, and other settings that only the server sends. To keep a restriction on these runs, set it in the device's configuration as well.

**Symptom: those runs started about two minutes late.** Claude Desktop 20.12914.0 or later first waits for three failed tries to reach the server, which takes about two minutes. Earlier versions don't wait.